**Q: I've written plenty of shell tooling, but how should a Claude Code slash command report that a script it ran has failed?**

The error recovery guidance pattern in `documentation-patterns.md`, from the command-development skill of the plugin-dev plugin in Anthropic's claude-plugins-official repository, covers this. Its template runs the script with the bash execution syntax, an exclamation mark followed by the command in backticks, and checks for a non-zero exit code:

```markdown
!`risky-operation.sh`

if [ $? -ne 0 ]; then
  ❌ OPERATION FAILED
```

The failure message has four parts. WHAT HAPPENED says the script returned a non-zero exit code. WHAT THIS MEANS describes the possible state afterwards. RECOVERY STEPS is a numbered list. NEED HELP? points to a troubleshooting guide, `/help troubleshooting`, and gives an error code to quote to support, `ERR_OP_FAILED_001` in the sample.